**Who does what when rolling out Cowork under Claude's HIPAA configuration?**

*Asked by an IT admin:* I manage our Macs and Windows machines. Am I the one who switches HIPAA on, and should I do that first?

The work is split between two roles on Claude Enterprise. The Primary Owner of your Claude organization applies the HIPAA configuration. As the IT or security administrator, your part is preparing the macOS and Windows computers where members run Cowork in Claude Desktop, which includes updating Claude Desktop and allowing its network access.

On order, Anthropic recommends that you begin with the computer preparation and finish it before the Primary Owner applies the configuration. Coordinate the timing with the Primary Owner so the devices are ready first.